Among decision makers at director level or higher who use only off-the-shelf AI agents, 54% were very optimistic about the role agents would play at their organization in 2026, and another 42% were somewhat optimistic. Few chose anything else: 1% were neutral, 1% were somewhat pessimistic and 1% said it was too early to say. These totals come from the chapter "The path forward" in the 2026 State of AI Agents Report on claude.com.